The shared build host at a game studio already has a default environment saved in its Claude Code settings. Marco, who runs release testing, worries that his smoke test will land there, so he plans to rewrite the settings file before each run and restore it afterwards.

That workaround is unnecessary. In the Claude Code CLI, the `--environment` flag takes precedence over the `remote.defaultEnvironmentId` setting. When Marco names his test environment on the command line, the session is created there, and the saved setting can stay as it is.

```bash
claude -p "<prompt>" --environment "$CLAUDE_TEST_ENVIRONMENT_ID" --output-format json
```

Here `CLAUDE_TEST_ENVIRONMENT_ID` holds the `ccpool_...` ID of a self-hosted environment, which runs Claude Code cloud sessions on a runner image his team maintains. Self-hosted environments are in public beta on Team and Enterprise plans, and the flag needs Claude Code v2.1.224 or later on the dispatching machine.